# Decision Guide: Where Content Belongs in a Claude Code Plugin Skill

The skill-development skill in Anthropic's plugin-dev plugin assigns each kind of content to one of four places. The split follows progressive disclosure, the staged way in which Claude Code loads a skill. After discovering a skill automatically (by scanning the plugin's `skills/` directory for subdirectories holding `SKILL.md`), Claude Code always loads its name and description, loads the `SKILL.md` body when the skill triggers, and loads references and examples when needed.

**Is it core material?** Put it in `SKILL.md`, which is always loaded when the skill triggers. This covers core concepts and overview, essential procedures and workflows, quick reference tables, the most common use cases, and pointers to references, examples and scripts. Stay under 3,000 words, ideally at 1,500-2,000.

**Is it depth to consult on demand?** Move it to `references/`, which is loaded as needed. Detailed patterns and advanced techniques go here, as do comprehensive API documentation, migration guides, edge cases and troubleshooting, and extensive examples and walkthroughs. Each reference file can be large, at 2,000-5,000+ words.

**Is it working code for users to copy and adapt directly?** Place it in `examples/`, the home of complete runnable scripts, configuration files, template files and real-world usage examples.

**Is it a utility?** Store it in `scripts/`, which holds validation tools, testing helpers, parsing utilities and automation scripts. These should be executable and documented.